**Skip rules in oc-status**

The oc-status skill, which drafts status requests to outside counsel in Anthropic's litigation-legal plugin (anthropics/claude-for-legal), gives Claude two skip rules. Matters that had a status update in the last 10 days are left out, because there is no need to re-ping the firm. Matters where `outside_counsel.email` is null are handled partially: no Gmail draft is made, since a Gmail draft requires an email address, but Claude still produces the markdown version of the email.